**`ANTHROPIC_AUTH_TOKEN` for cURL**

`ANTHROPIC_AUTH_TOKEN` holds the operator service account's access token for cURL requests to the Claude API in Linked billing (beta). The operator service account is the developer's own identity for requests billed to a customer's Claude organization. Set the variable only where the cURL requests run. SDK and CLI code authenticates through federation, and this variable takes priority over federation when it is present.

```bash
# Where SDK or CLI code runs
unset ANTHROPIC_AUTH_TOKEN
```